**Q: First thing quote-build does in Claude for Manufacturing?**

It finds the plant setup. The `quote-build` skill in the Claude for Manufacturing plugin tells Claude to run the shared script `plant_setup.py` with the `find` command, working from the task's own folder and never using `cd` to enter the plugin:

```
python3 -I <this skill's folder>/../../shared/scripts/plant_setup.py find
```

Claude then carries out the `setup_page_first` step. After that, it reads the plant profile at `profile_path` and any rate at `rates_path`, following the plugin's `shared/replies.md`. The profile holds configuration such as the cost map that names the ERP field for each cost.